Hitting the 5-hour usage limit in a Claude Desktop Code session stopped causing sent messages to fail as of 2026-09-04. A message submitted during the limit was held above the composer, and the user had three choices for it: change the text, cancel it, or send it at a time of their choosing. This holding behavior was the queue that v1.46388.1 added to Code.